**Q: How long does the Zoom plugin's RTMS bot wait between reconnect tries?**

The wait doubles with each attempt, a pattern called exponential backoff. In the RTMS (Real-Time Media Streams) bot example from the Zoom plugin in Anthropic's knowledge-work-plugins repository, the delay is a configured base value multiplied by 2 raised to the attempt number minus one. The code comment illustrates the sequence as 2s, 4s, 8s and onward.

```javascript
// Exponential backoff: 2s, 4s, 8s...
const delay = this.config.reconnect_base_delay_ms 
              * Math.pow(2, this.reconnectionAttempt - 1);
```

After sleeping for that delay, the bot calls `connect()` again. When that succeeds, it sets `this.reconnectionAttempt = 0`, so a later disconnection begins again from the base delay.